When a user sends an image or a PDF in a Claude session on their own machine, that block doesn't come back in the transcript, and neither do other binary or structured blocks. The Compliance API's local session messages endpoint (Claude Enterprise organizations only) substitutes a `text` block whose `truncated` field is `true` and whose text names the omitted block type. An image yields `[image content not shown]`, an instance of the general form `[<block type> content not shown]`.